`claude_project_tags_updated` is the activity in the Compliance API's Activity Feed for following changes to a claude.ai project's tags. It matters because a tag change might not change the project's `updated_at`. The activity lists the IDs of the tag keys that changed. It never includes a tag key's text or a tag value. Tags are available to eligible Claude Enterprise organizations.